**The "hold on" button that broke the spinner**

Architects use a tool whose agent checks drawing sets against a style guide. A "hold on" button interrupts the session. After someone presses it, the spinner keeps turning, and later no summary shows up.

The tool relies on events from a workflow run in Claude Managed Agents (beta), meaning one execution of an agent-written program that runs many agents. An interrupt makes three of its usual signals uncertain:

- A pause after an interrupt might send no `workflow_run.status_idle`.
- A resume after an interrupt might send no `workflow_run.status_running`.
- The agent might not get its turn to read how the run ended.

The interface therefore shouldn't wait on either status event once the button has been pressed. When `workflow_run.status_ended` arrives after an interrupt, the client either reads the event's `result` and displays the outcome itself, or sends a `user.message` asking the agent to report.